**`client.beta.sessions.events.stream` with `event_deltas`**

In the Anthropic Python SDK, `client.beta.sessions.events.stream` opens the session-level stream of a Claude Managed Agents session (beta). Passing `event_deltas=["agent.message"]` previews the coordinator's text as it is generated. Fold `event_start`, `event_delta` and `agent.message` events into one snapshot with `accumulate_managed_agents_event`. The connection previews only the primary thread, so each `session.thread_created` event should start a background thread for the new child. Below, `watch_child` is your own function that streams that child's thread.

```python
import threading
from anthropic.lib.sessions import accumulate_managed_agents_event

snapshot = None
with client.beta.sessions.events.stream(
    session.id,
    event_deltas=["agent.message"],
    betas=["managed-agents-2026-04-01"],
) as stream:
    for ev in stream:
        if ev.type in ("event_start", "event_delta", "agent.message"):
            snapshot = accumulate_managed_agents_event(snapshot, ev)
        elif ev.type == "session.thread_created":
            threading.Thread(
                target=watch_child,
                args=(ev.session_thread_id, ev.agent_name),
                daemon=True,
            ).start()
        elif ev.type in ("session.status_idle", "session.status_terminated"):
            break
```